# Code review: a shell script that removes a Claude Code plugin

A teammate submitted this script to measure the plugin `formatter@your-org` and take it out of a project, where it was installed at project scope:

```bash
claude plugin details formatter
claude plugin disable formatter@your-org
claude plugin uninstall formatter@your-org
```

**General approach: fine.** `claude plugin install`, `enable`, `disable`, and `uninstall` are ordinary terminal commands that need no Claude Code session. They change the same settings the `/plugin` panel does.

**Line 1: keep it.** For an installed plugin, `claude plugin details <name>` prints an `Always-on` line, the token count the plugin adds to each session where it's enabled. Its per-component rows reveal which skill or agent is the biggest contributor.

**Line 2: this can be refused.** With no `--scope`, `disable` acts on the most specific scope whose settings already list the plugin, and `enable` behaves the same way. If another enabled plugin still depends on `formatter@your-org`, Claude Code won't disable it and prints a chained command that disables both in the right order.

**Line 3: wrong scope.** `install` and `uninstall` default to user scope when `--scope` is omitted, so this line targets the user scope and not the project. All four commands accept `--scope` to target one scope, and here it's needed.

For reference, this sequence disables the plugin, re-enables it, and then uninstalls it at project scope:

```bash
claude plugin disable formatter@your-org
claude plugin enable formatter@your-org
claude plugin uninstall formatter@your-org --scope project
```

Please copy the `--scope project` flag from the last line into your script.